Getting a normal reply from Claude doesn't prove that a customer's request ran under Enterprise Frontier Safeguards (EFS). On Claude Platform, traffic sent via a workspace other than the intended one can complete without EFS. To check the routing, a platform offering EFS looks at the credential, because whichever workspace the credential acts on is the one a Messages API request passes through.